**Input formats of single-cell-rna-qc**

The single-cell-rna-qc skill, part of the Bio-Research plugin in Anthropic's anthropics/knowledge-work-plugins repository, accepts two kinds of input file for its quality control of single-cell RNA-seq data. The first is `.h5ad`, the AnnData format that comes from scanpy and Python workflows. The second is `.h5`, the output written by 10X Genomics Cell Ranger.